An agency built a hiking-route planner on Claude Fable 5.2 for an outdoor retailer, and production traffic runs under the retailer's Anthropic organization. When users report that the planner loses its train of thought, the agency copies the recorded requests and prepares to resend them with its own API key.

That run would be wasted. The test is a preserved-thinking replay, in which the Claude API checks whether earlier `thinking` blocks still match the conversation sent with them. A capture replayed with a key from a different organization is not diagnosed, so the outcome reveals nothing about how the planner edits its history. The key given to `drop_block_probe.py` has to come from the organization that produced the capture, here the retailer's. The best arrangement is a dedicated key or workspace inside that organization. Replayed `/v1/messages` requests are billed.